**Questions from Claude Console developers about the Claude Tag API**

*I already have a key from the Claude Console. Can I reuse it?*

No. The Claude Tag API, the beta API that manages Claude Tag in Slack, doesn't work with keys made in the Claude Console. It needs an Enterprise Admin API key, and your organization's primary owner creates that key in claude.ai under **Organization settings > API** (https://claude.ai/admin-settings/api-access).

*My company uses Claude Platform. Does that make us eligible?*

Eligibility depends on being a Claude Enterprise organization, because the API is offered to those organizations only. Claude Tag is a claude.ai product. It has no connection to the Claude Console or to Claude Platform organizations, workspaces, and API usage.

*Where do I put the organization ID?*

Nowhere. The key has to belong to the Claude Enterprise organization as a whole, and each request acts on that organization. No request names one.

*What happens if I send `anthropic-workspace-id`?*

The API ignores the header, since nothing in Claude Tag belongs to a Claude Platform workspace.

*The API mentions workspaces, though. Is my `wrkspc_` ID one of them?*

It isn't. An ID starting with `wrkspc_` identifies a Claude Platform workspace and is unrelated. The workspaces here are Slack workspaces. Slack's own ID for one begins with `T`, or with `E` for an Enterprise Grid. Slack's API uses the word "team" for a workspace, so this value is the team ID. Slack's own channel IDs begin with `C` or `G`.

*Which beta header applies?*

Requests carry `anthropic-beta: experimental-claude-tag-2026-10-21`.